The stakeholder-update skill in Anthropic's product-management plugin offers four tips for facilitating a stand-up, the team's daily sync. Keep it to 15 minutes, and take any discussions that emerge offline. Focus on blockers, which the skill calls the highest-value part of standup. Track those blockers and follow up on their resolution. Cancel the stand-up when there is nothing to sync on, out of respect for people's time.